The API can refuse stored `thinking` blocks in an anthropics/commerce-agents session after a release alters the system prompt or the tool list. The same risk arises when a conversation compacted by an earlier model goes back to a Claude 5.5 model. The repository's deployment guide offers two remedies, which are opening a new session or discarding those stored blocks. It traces the risk to the 5.5 models' signed thinking, whose signature extends to the system prompt and the tools.